**Onboarding memo: reading Claude responses in our Python client**

Welcome. Our client calls Claude through Amazon Bedrock and Microsoft Foundry. Thinking, the feature that lets Claude reason before answering, is stable on both. It is equally stable on the Claude API, Bedrock's bedrock-runtime, Claude Platform on AWS, and Claude Models on Google Cloud (Anthropic managed or Google managed). The feature is eligible for zero data retention (ZDR), although Covered Models carry restrictions.

Start with how we extract an answer:

```python
answer = "".join(
    block.text for block in response.content if block.type == "text"
)
```

The filter on `type` matters. Any response containing thinking opens with a `thinking` block, so `response.content[0].text` fails.

Next, expect blank reasoning. The `display` value inside `thinking` decides what text a block carries. Many models default to `"omitted"`, which gives a signature and nothing readable. Set `"summarized"` to get text, and note that Claude Opus 5.6 and Claude Sonnet 5.6 can still return an empty block. The beta value `"titles"` delivers thinking titles to streaming requests only, and not to every block.

Finally, a response may hold no `thinking` block at all, which the code above tolerates. Work through the causes in order of likelihood:

1. Adaptive thinking judged that Claude could answer directly.
2. The model keeps thinking off until the request sets `thinking`.
3. The request forced a tool call through `tool_choice`.
4. The thinking setting changed in the middle of a tool loop.

If the first cause applies and the request deserved more reasoning, raise effort.